# Worked example: a Claude Tag thread that went quiet

Priya mentions `@Claude` in a Slack channel and asks for a long piece of work. Claude Tag, the feature that handles such mentions, adds a reaction to her message, and a working indicator appears under the thread. No reply follows. In a DM she would have seen an "is thinking…" line instead.

Her message probably wasn't dropped. A reaction or an indicator with no reply usually shows that Claude is still busy with the task. To be sure, she writes in the same thread:

```
@Claude !status
```

Claude answers with a note that only Priya can see. It says whether Claude is still working and for how long, and asking doesn't interrupt the work. What she does next depends on that note and on the time elapsed.

**The note says that Claude is working.** If the time is reasonable for the task, she waits.

**The note says that Claude got disconnected.** She @-mentions Claude in the thread, and it continues from the point where it stopped. A restart isn't needed.

**The silence has run well past what the task should take.** Only then does she send this in the thread:

```
@Claude !restart
```

That command archives the session, meaning the run of work Claude was doing for the thread, and opens a fresh one that still reads the thread. She could also open a new thread and state the request again.

Priya keeps `!restart` for last because it abandons whatever the session was midway through, and that work can't be resumed. A quiet session may be in the middle of a long task.